**Q: One of our marketplaces has a null `sync_status`. Did its sync break?**

A null does not signal a failure. In items of the `anthropic_beta_plugin_marketplaces` data source in the Anthropic Terraform provider, `sync_status` stays null until a synchronization is first attempted. It is therefore always null for a `manual` plugin marketplace, one whose Plugins are uploaded.

Once an attempt has been made, the attribute reports the outcome of the most recent synchronization. The named values are `success`, `in_progress`, `failed_content`, `failed_transient`, `failed_auth` and `failed_limits`. A value the API does not yet name is returned as stored, so logic that checks the status should expect strings outside that list.